**Inviting twenty people at once**

An onboarding coordinator, Sofia, has a spreadsheet column of twenty new hires' email addresses and a Claude project full of training material. Her company is on a Team plan, and she would rather not type each person in separately.

Project sharing in Claude accepts a pasted list of addresses. It is available on Team and Enterprise plans for users in the same organization, unless an admin has turned it off. Sofia's steps:

1. Open the project.
2. Click "Share project," found to the right of the project name.
3. Paste the list of email addresses for bulk sharing. Individuals can also be added by name or email address.
4. Pick a permission level for each member: "Can view" to see and chat without editing, or "Can edit" to change instructions and knowledge.
5. Click "Share," which sends the invitations.